**Q: `ConsoleSpanExporter` and `SimpleSpanProcessor`: are those imported from the `anthropic` package? My editor can't resolve them.**

They come from OpenTelemetry, specifically the `opentelemetry.sdk.trace.export` module. For console tracing of Anthropic Python SDK calls, only the client class is imported from `anthropic`. The full set is four lines:

```python
from anthropic import Anthropic
from opentelemetry import trace
from opentelemetry.sdk.trace import TracerProvider
from opentelemetry.sdk.trace.export import ConsoleSpanExporter, SimpleSpanProcessor
```

Each name has a role in the setup. `TracerProvider()` creates the provider, `provider.add_span_processor(SimpleSpanProcessor(ConsoleSpanExporter()))` makes it print every span, and `trace.set_tracer_provider(provider)` registers it. Do that registration before the first call to be traced, then send requests through `Anthropic()`.